A developer supporting a finance team sees uppercase type codes next to the team's reports and cannot tell which code belongs to the gains report the tax manager keeps asking about. The Report Analysis Playbook in the `tres-report-analyzer` skill of the TRES Finance plugin for Claude Code pairs report names with codes, including these:

- Ledger Reconciliation: `RECONCILIATION_LEDGER`
- Asset Roll Forward: `ASSET_ROLL_FORWARD`
- Cost Basis Roll Forward: `COST_BASIS_ROLL_FORWARD`
- Realized Gains & Losses: `EXTENDED_RAW_TRANSACTIONS`
- Asset Balances: `RAW_BALANCES`
- Historical Balance Format: `HISTORICAL_BALANCE`
- Asset Balances V2: `RAW_BALANCES_V2`
- Asset Balances - Archives: `ARCHIVED_BALANCES`

The report the tax manager wants, Realized Gains & Losses, is `EXTENDED_RAW_TRANSACTIONS`, a code whose wording does not echo the name. The playbook heads each checklist with both name and code.